Marta maintains several front-end projects and changes Node versions with nvm, the Node version switcher, which she has on both Windows and WSL, the Linux environment on Windows. Since installing Claude Code with `npm install -g` inside WSL, she has noticed that switching versions there misbehaves.

WSL imports the Windows PATH by default, so the Windows nvm takes priority. The most common cause is that nvm isn't loaded in her Linux shell. To load it for the current session only:

```bash
source ~/.nvm/nvm.sh
```

To make the fix last, she adds the loader to `~/.bashrc` or `~/.zshrc`:

```bash
export NVM_DIR="$HOME/.nvm"
[ -s "$NVM_DIR/nvm.sh" ] && \. "$NVM_DIR/nvm.sh"
[ -s "$NVM_DIR/bash_completion" ] && \. "$NVM_DIR/bash_completion"
```

The conflict affects Claude Code installed through npm in WSL. A native-installer setup doesn't need these steps.